An incoming message can be simulated in a Claude Code mod test by calling `$.session.receive({ origin: { kind: 'peer-send-message' }, text })`, where `text` is the message, with `($, e) => ({ text: e.text })` registered through `on` as the `session.receive` stub. Outgoing messages are confirmed by a stand-in returning `{ isDelivered: true }`. When checking the recipient there, expect a plain string in `e.to`, even where the mod addressed it as `{ sessionId }`. That second stub is registered under the name `session.send`.